**Commentary that arrives before a tool call**

A user asks, "What's the weather like in San Francisco right now, and what time is it there?" With `tool_choice` at `auto` in the Messages API, a Claude model such as Claude Opus 5.6 often says something to the user before it calls a tool, which helps the user follow what is happening. The remark and the call come back as separate items, a `text` block and then a `tool_use` block, inside the assistant's `content` array:

```json
[
  {"type": "text", "text": "I'll help you check the current weather and time in San Francisco."},
  {"type": "tool_use", "id": "toolu_01A09q90qw90lq917835lq9", "name": "get_weather", "input": {"location": "San Francisco, CA"}}
]
```